**I assumed that even at AI-heavy companies like Ramp, people still start most of the agent runs themselves. Is that right?**

Not at Ramp. The introduction to the Ramp episode of Office Hours with Boris Cherny states that more agent sessions at Ramp are now kicked off by automations than by humans, so human-started sessions are the smaller share there. That episode, "Building for the model that doesn't exist yet," is a conversation between Boris Cherny, who created Claude Code at Anthropic, and two Ramp engineering leaders: CTO Rahul Sengottuvelu and Staff Software Engineer Austin Ray. The statement describes Ramp specifically, as of that interview.